**Config versus response: where does the true model name live?**

*Comparing two prompt variants on the Claude API. Both runs log the model from our settings file. Is that good enough as proof?*

It is not, since your settings only record what you asked for. Run one smoke case, a single quick request through the eval, and read the `model` field from the response to see what served it. Silent server-side substitution invalidates every comparison, including the one between your two variants. The `/claude-api hillclimb` workflow lists this among the checks that must pass before round 1 of tuning against a fixed eval. The `runner-scaffold.mjs` runner asserts it by default, while a runner you supply yourself has to be checked.